A small agency runs a recipe chatbot for one client and a contract summarizer for another, both on the Claude API. At the end of each month, the lead developer tries to work out which project spent what, and she worries that a traffic spike on the chatbot could use up the money meant for the summarizer.

Workspaces in the Developer Console fit this setup. Anthropic added them on September 10, 2024. They allow an organization to group API keys, track usage by project, set custom spend or rate limits, and control access with user roles. She can create one workspace per client project and group that project's API keys under it. A custom spend limit on the chatbot's workspace addresses the spike, and user roles control who on her team has access.